A freelance developer receives a ticket from a property-management client: "Connect our tenant inbox to Claude Models on Google Cloud." No code exists yet, and the ticket says nothing more.

The ticket is ambiguous. "Claude Models on Google Cloud" without a parenthetical covers two offerings. Claude Models on Google Cloud (Anthropic managed) is the Claude API operated by Anthropic. Claude Models on Google Cloud (Google managed) is Claude on Vertex AI, operated by Google, with its own endpoints, request format and feature set. Plain "Google Cloud" is equally unclear.

Three signs can settle it: the SDK client name (`GoogleCloud` or `Vertex`), the request host (`claude.googleapis.com` or one containing `aiplatform`), and the IAM roles (such as `roles/claude.user`, or Google's own Vertex AI roles). When none of these is available, the developer should ask the client which offering it uses.